The session runtime charge of Claude Managed Agents is $0.08 USD per session-hour, metered to the millisecond. It accrues only while the session's status is `running`. The statuses `idle` (waiting for your next message or a tool confirmation), `rescheduling` and `terminated` add nothing. Async tools need attention: such a session stays `running` while other work continues, even when one tool call is waiting for your answer. On Amazon Bedrock, AWS bills the session and this rate doesn't apply.